# Design note: names, parameters and error text in a tool function for Claude

This note explains three design choices in `get_current_datetime`, a Python tool function for an application built on the Claude API. A tool function is a plain function that gets executed when Claude decides it needs more information to help a user.

```python
from datetime import datetime

def get_current_datetime(date_format="%Y-%m-%d %H:%M:%S"):
    if not date_format:
        raise ValueError("date_format cannot be empty")
    return datetime.now().strftime(date_format)
```

**The format is a parameter.** Accepting `date_format` lets Claude request the time in different formats from a single function. A call with no argument, `get_current_datetime()`, uses the default `"%Y-%m-%d %H:%M:%S"` and returns year-month-day hour:minute:second, for example "2024-01-15 14:30:25". When only the hour and minute are wanted, `get_current_datetime("%H:%M")` returns a value like "14:30".

**The names state their purpose.** A tool function's name should clearly indicate what it is for, and the same rule holds for every parameter name. `get_current_datetime` identifies the value being fetched, and `date_format` identifies what the argument sets.

**The error text is written for Claude to read.** Error messages from a tool function are visible to Claude, which might retry the call with corrected parameters. The message "date_format cannot be empty" therefore identifies both the parameter and what is wrong with it. A weather tool follows the same reasoning with "Location cannot be empty": after seeing that error, Claude might try the function again and supply a proper location value.